**The init message in the Claude Agent SDK**

The init message is the system initialization message of a Claude Agent SDK session, and it reports the loaded plugins, skills and commands. TypeScript exposes them as the properties `message.plugins`, `message.skills` and `message.slash_commands`. Python delivers a `SystemMessage` whose `subtype` is `"init"` and keeps the same three lists in `message.data`. Both checks go inside the loop over `query()`.

```typescript
if (message.type === "system" && message.subtype === "init") {
  console.log(message.plugins, message.skills, message.slash_commands);
}
```

```python
if isinstance(message, SystemMessage) and message.subtype == "init":
    print(message.data.get("plugins"))
    print(message.data.get("skills"))
    print(message.data.get("slash_commands"))
```